Headline scores that Anthropic gives for DeepResearch Bench II, a rubric-graded research benchmark, are averages over 44 tasks, although the subset measured on November 3, 2026, contained 50. A task counted only if every model-and-effort setting answered it and the judge (Claude Opus 4.6) graded it fully. Six tasks missed that bar. Four were biology tasks, one was a survey of computer security research, and on the last a safety check that Anthropic adds to its own evaluations stopped one attempt by Claude Sonnet 5.5.